Briefing: Anthropic's August 21, 2026 cyber defense announcement

On August 21, 2026, Anthropic set out four steps for bringing the cybersecurity capabilities of Claude Mythos 5 to more defenders.

1. Partner tools. Anthropic was working to integrate Mythos 5 into partners' cyber defense products, and it described availability there as coming soon.
2. Claude Security. Scans in Anthropic's codebase-scanning product began running on Mythos 5.
3. The Defender Advantage Fund (0xDAF). This new fund put $35 million in credits toward open-source security. Its grants target three kinds of work: patching live vulnerabilities in widely used projects, automating scanning and patching in forms that other projects can replicate, and helping projects take on more ambitious security approaches that make them resistant to whole classes of attack.
4. The Cyber Verification Program. The program already gave vetted organizations dual-use capabilities and reduced safeguards on Claude Opus and Sonnet models, for legitimate cybersecurity work on systems they are authorized to protect. Anthropic said it would widen the program in the coming weeks to cover broader dual-use capabilities on Opus and Sonnet, with Mythos-class access to follow.

Anthropic tied these changes to one argument about where danger comes from. In its account, the riskiest behavior happens when a user has direct access to a model, because a malicious actor can then try to steer it toward harmful uses. When a user can receive only a specific output, for instance a patch for a vulnerability or a security alert, Anthropic considers the risk much lower. The company said the changes give users more access to defensive results while keeping appropriate guardrails around direct access to the model.